To run an existing Claude Managed Agents agent once on `claude-sonnet-5-6` with its system prompt removed, describe both changes in the session create call (beta). In Python, `None` clears the prompt and a model object names the replacement. Both go in an `agent_with_overrides` dictionary, and the results appear under `override_session.agent`.

```python
override_session = client.beta.sessions.create(
    agent={"type": "agent_with_overrides", "id": agent.id,
           "model": {"id": "claude-sonnet-5-6"}, "system": None},
    environment_id=environment.id,
)
print(f"Model: {override_session.agent.model.id}")
print(f"System: {override_session.agent.system}")
```